# Design note: content types for an MCP project-browser server

**Context.** The server exposes project files through tools and follows the Model Context Protocol (MCP) schema, version 2026-07-28. In that version a `ContentBlock` is one of `TextContent`, `ImageContent`, `AudioContent`, `ResourceLink` or `EmbeddedResource`. `TextResourceContents` and `BlobResourceContents` are not among the five. They appear inside the `resource` field of an `EmbeddedResource`.

**Text files.** A file that a tool opens is embedded as text. The URI, MIME type and text go inside `resource`, and `annotations` sits beside it at the top level of the block.

```json
{
  "type": "resource",
  "resource": {
    "uri": "file:///project/src/main.rs",
    "mimeType": "text/x-rust",
    "text": "fn main() {\n    println!(\"Hello world!\");\n}"
  },
  "annotations": {
    "audience": ["user", "assistant"],
    "priority": 0.7,
    "lastModified": "2025-05-03T14:30:00Z"
  }
}
```

**Binary files.** For these, `resource` holds a `BlobResourceContents` object. Its `uri` and `blob` fields are required, and `blob` is the item's binary data as a base64-encoded string. The server sets the optional `mimeType` when the type is known and leaves out the optional `_meta`.

```json
{
  "uri": "file:///example.png",
  "mimeType": "image/png",
  "blob": "iVBORw0KGgoAAAANSUhEUgAAAAEAAAABCAYAAAAfFcSJAAAADUlEQVR42mNk+M9QDwADhgGAWjR9awAAAABJRU5ErkJggg=="
}
```

**Search results.** A search tool returns one `ResourceLink` per match. The server fills in `description` on each link even though the field is optional. It states what the resource represents, and a client can use it as a kind of hint that improves the LLM's understanding of which resources are available.